**A pairing conversation: sizing `max_tokens` for a very large input**

Two engineers were writing a Python script that sends long transcripts to `claude-opus-5-6` through the Claude Messages API.

"The transcripts vary so much that I can't tell how much room is left for the answer," said the first. "Do I have to measure each one?"

"Not exactly," said the second. "Ask for a lot. If the model's context window fills before `max_tokens` is reached, the response ends with `stop_reason` set to `model_context_window_exceeded`. What you get is valid, only cut short. That value is what lets you request the maximum without knowing the exact input size."

"Then I'll put in an enormous number."

"Not on a plain call. The Anthropic Python SDK requires streaming once `max_tokens` goes above about 21k. If you aren't streaming, use something like 20000."

They wrote this:

```python
import anthropic

client = anthropic.Anthropic()
transcript = open("transcript.txt").read()

response = client.beta.messages.create(
    model="claude-opus-5-6",
    max_tokens=20000,
    messages=[{"role": "user", "content": transcript}],
)

if response.stop_reason == "model_context_window_exceeded":
    print("Output truncated by the context window")
```

"One of our other jobs runs on a model older than Claude 4.5," said the first. "Same behavior?"

"Only if you opt in. The API can return this value on Claude 4.5 and later models. For earlier ones, add the `model-context-window-exceeded-2025-08-26` beta header. Also note that this script doesn't enable Resumable Messages, which is in beta. A request that does would follow that feature's steps for this stop reason."